Deadlines keep slipping in a translation agency's project team, and its director cannot tell whether the cause is too few people or work piling up at one step. She has a spreadsheet of who worked on what. The Operations plugin from anthropics/knowledge-work-plugins addresses this kind of question with a slash command for planning resource capacity:

```
/capacity-plan
```

It plans through workload analysis, headcount modeling and utilization forecasting. The director can upload her team data or simply describe her resources. In return she gets utilization analysis, bottleneck identification and headcount recommendations, which speak to both of her suspicions.

The command runs standalone on uploaded data or a description of the team. A connected project tracker "supercharges" capacity planning with workload data.